**How much of my Claude output token count was thinking?**

Read `usage.output_tokens_details.thinking_tokens` on the Claude API reply. That number is the portion of `output_tokens` spent on thinking, so treat it as part of the output total and not as an extra amount on top. Anthropic's latency optimization cookbook guards against the details object being missing, using the Python SDK:

```python
usage = message.usage
details = getattr(usage, "output_tokens_details", None)
thinking_tokens = details.thinking_tokens if details else 0
```

`getattr` with a default of `None` avoids an error when `output_tokens_details` is absent, and the thinking count is then recorded as zero. In the cookbook's timing tables the value appears under the heading "of which thinking", beside the output tokens column.